Giving a system prompt to one of the requests in a Message Batch is done within that request's own settings. Each item in the `requests` array of the Claude API's beta `POST /v1/messages/batches` call carries its Messages API creation parameters in `params`, where the conversation turns go in `messages`. The system prompt can be supplied next to them, through the top-level parameter named `system`.